**Q: I've mentored students for years and want the short version. What principles does Skill 8 of the Bio-Research plugin's scientific-problem-selection skill ask people to follow?**

Skill 8 (Integration and Synthesis) lists seven. Integration, not duplication, means each skill's output serves a purpose in the whole. Story over catalog asks researchers to communicate choices, not just facts. Passion matters because authentic enthusiasm persuades. The plan is a living one, revisited quarterly. Alignment means that project, values and career fit together. Preparation refers to having thought through contingencies. The seventh, communication, is being able to pitch the project clearly to anyone.